**Q: Am I right that `TOOLS.md` is the one file I have to author myself for a Binder Gauntlet run?**

Yes. The guide for Anthropic's `binder-gauntlet` skill, which designs and checks de novo miniprotein binders in Claude Code, says of `TOOLS.md`: "This is the only file you write." Its job is to tell Claude how to call each tool on your machine. You don't begin from a blank page, because the `anthropics/life-sciences` repository includes a template. With the repository cloned to `~/life-sciences`, copy the template into your working folder:

```bash
cp ~/life-sciences/binder-gauntlet/TOOLS.md.example TOOLS.md
```

Fill it in before the setup check. That check and the design brief are both text that you paste into Claude Code from the guide.